**Q: People write big numbers with commas, like 1,984,135. Is there a worked example of what Claude actually sends to a calculator tool for a question like that?**

There is one in the sample output of the Claude Cookbook recipe "Using a calculator tool with Claude" (April 3, 2024), a Python example whose code sets the model to `claude-opus-4-1`. The user asked "What is the result of 1,984,135 * 9,343,116?" Claude requested the custom `calculator` tool and dropped the commas from the expression:

```
Tool Used: calculator
Tool Input: {'expression': '1984135 * 9343116'}
Tool Result: 18538003464660
```

The application computed `18538003464660` and returned it. Claude then put commas back in its reply: "Therefore, the result of 1,984,135 * 9,343,116 is 18,538,003,464,660."